Reviewing what an agent has written down, correcting a line of it, or moving the content in or out is possible from two places in Claude Managed Agents: the Claude Console and the API. Both let you read and edit stored documents directly, which covers tuning, import and export. The unit you work on is identified by its path inside a memory store (beta), the collection that persists across sessions, and it is called a memory.